# Decision guide: three either/or choices for Claude apps gateway on AWS

Claude apps gateway sits between Claude Code clients and a model upstream such as Amazon Bedrock. Three parts of an AWS deployment each offer two routes.

## Where do AWS credentials come from?

- **Choose an ECS task role or EKS IRSA** (an IAM role bound to the pod's service account). This is the preferred route. Fargate task roles and IRSA bypass instance metadata entirely.
- **Use EC2 instance credentials only if unavoidable.** An ECS task on the EC2 launch type without a task role, or a pod on an EKS node without IRSA, falls back to instance metadata. IMDSv2's default hop limit of 1 stops that inside a container, so all Bedrock requests return 502 and the log reads `Could not load credentials from any providers`. Raising the limit lets credentials load, though it carries tradeoffs:

```bash
aws ec2 modify-instance-metadata-options --instance-id <id> --http-put-response-hop-limit 2
```

## How do quiet streams survive the load balancer?

With a Bedrock or Claude Platform on AWS upstream, a gateway before v2.1.229 stays silent while the upstream does, for example during extended thinking. The Application Load Balancer's default ends a connection after 60 idle seconds, cutting the response off.

- **If you can upgrade,** move to v2.1.229 or later.
- **Otherwise,** set `idle_timeout.timeout_seconds` to `3600`, using `modify-load-balancer-attributes` or, on EKS, the `load-balancer-attributes` Ingress annotation.

## How do ECS tasks in private subnets get out?

- **With a NAT gateway,** send egress through it.
- **Without one,** add interface endpoints for Secrets Manager, ECR, and CloudWatch Logs (the `awslogs` driver needs the last at the same stage), plus an S3 gateway endpoint.

A task with no path to Secrets Manager or ECR stops with `ResourceInitializationError`.